Rahul copied his web chat handler into a workplace messaging bot unchanged, and now wonders whether waiting for a long research answer and reusing the thread's identifier will still work.

Neither carries over when the Chat SDK × Claude Managed Agents quickstart (anthropics/claude-quickstarts) is ported to Slack, Teams, Discord, Telegram or WhatsApp. Those are webhook surfaces, where the handler must acknowledge within seconds and post its reply later. Turns there should be dispatched fire-and-forget, without awaiting them, which is the opposite of the web adapter's awaited handler. The web version also treats the conversation ID as the Managed Agents session ID and stores nothing. On a webhook platform that shortcut doesn't travel, so Rahul's handler must create a session for each new platform thread and keep the thread-to-session mapping. The notes are in `skill.md`, "Two held streams".